**If Claude for PowerPoint makes a chart, it's a pasted picture I can't change afterward, right?**

No, the visuals are not static images. Claude for PowerPoint, the Claude add-in for PowerPoint, converts bullet points into diagrams, process flows, or native PowerPoint charts, and you can edit what it produces directly in the deck.

For a slide listing steps as bullets, try "Turn these bullets into a process flow diagram." For numbers, a prompt like "Create a bar chart comparing Q1 to Q4 performance" gives you an editable native chart, so you can adjust it yourself once Claude has placed it.